**Imported plugins, skills, and scheduled tasks start switched off**

A scheduled task, saved skill, or uploaded plugin that arrives in Claude Desktop on third-party (3P) from another device's confirmed export file is inactive at first, and the user has to turn it on. An administrator can go further and exclude a whole category from the import by giving the matching key the value `false`. Scheduled tasks are excluded with `scheduledTasksEnabled`, saved skills with `skillCreationEnabled`, and uploaded plugins with `userPluginUploadsEnabled`.